**Q: What could stop me from sending my Sign in with Claude app for review? It has a back end, and I usually work in a project workspace.**

Two prerequisites apply to your setup. The first is the workspace: the Claude Console sends a review only from your organization's default workspace, so switch to it before you submit.

The second is client authentication. An app with a back end is a confidential client, and a confidential client must have authentication set up before publishing. On the app's **Client authentication** tab, that means either a client secret or a signed JWT, called a client assertion. Public clients send no credential and skip that setup. Sign in with Claude is in beta, so this behavior can change.